**Hook options `args` and `continueOnBlock` (Claude Code 2.1.139)**

`args` and `continueOnBlock` are two hook options that Claude Code added in version 2.1.139. The first is a field known as exec form:

```
args: string[]
```

With it, Claude Code spawns the hook's command directly without a shell, so path placeholders never need quoting. The second, `continueOnBlock`, is a config option for `PostToolUse` hooks. When it is set to `true`, the hook's rejection reason is fed back to Claude and the turn continues.